**Matching rule for mid-prompt command completion in Claude Code**

Mid-prompt command completion, which Claude Code offers when you type `/` after a space partway through a prompt, matches by prefix. A command counts as a match only when its name starts with the letters typed after the slash. One consequence is that writing a file path such as `/tmp/notes.md` in your message doesn't keep a list of commands open.